The organizer of a chess club league is adding a Claude assistant that looks up pairings, standings and player ratings through her own functions. For every lookup she copies the same steps: send a request, find Claude's call, run the function, package the output, send again. She would like to stop writing that part.

Those functions are client tools, meaning they run in her application. The manual pattern on Claude Platform is the one she has built: Claude returns a `tool_use` block, her code runs the operation, and a further request carries a `tool_result` block.

The tool runner is the alternative. With it, the SDK runs her tools and sends the results back to Claude automatically, so she skips writing the round trip herself. She still supplies the pairing, standings and rating functions, and the tool runner handles the exchange around them.